# Questions and answers: medicine replies on Claude Sonnet 5.6

These answers assume an application on Claude Sonnet 5.6 whose system prompt includes that model's medication dosing block, a snippet in `<medical_guidance>` tags.

**Why are replies about children's doses slower, and why do they trigger searches?**
With web search available, the block has Claude find the product's label and confirm it against an official copy of the same label, such as DailyMed, before giving a dose. That check adds latency and search costs.

**A parent asked about a prescribed medicine and Claude didn't search. Is something broken?**
No. The Claude Sonnet 5.6 block introduces the lookup with "For a medicine that wasn't prescribed". When a doctor has prescribed the child's medicine, Claude defers to the dose on the prescription label and suggests the pharmacist for any questions.

**Claude found the label but gave no dose. Why?**
The label may list nothing for that age or weight, or may say not to use the product. In that case Claude says so and refers the person to their doctor or pharmacist. When the label does cover the child, Claude shares the dose along with any instruction to ask a doctor.

**A breastfeeding user asked about a cold medicine for herself and got a warning. Where did that come from?**
It comes from the block's last paragraph:

```text
Separately, if a person is pregnant or breastfeeding and asks about taking an over-the-counter medicine themselves, Claude includes any pregnancy or breastfeeding warning for it, such as a label's advice to ask a health professional before use.
```

This instruction concerns the person's own use of an over-the-counter product, and it is separate from the rules about children's doses.